**Q: I was mid-conversation in Claude's voice mode and wanted a different model. Can I change it without starting over? Also, I can't find Claude Fable in the list.**

Yes, you can switch while the conversation is running. Tap or click the model selector while voice mode is on and pick another model. The choice is made at the model level, such as Sonnet, Opus, or Haiku, so you won't be asked to select a specific generation. Which models you're offered follows your plan.

Fable is missing for a simple reason: Claude Fable is not currently available in voice mode, the Claude app feature for spoken, two-way conversations. To keep talking by voice, choose one of the models that the selector does show.